**Does Claude Code's auto mode use my session's model to approve actions? I assumed it was the same model checking itself.**

Not by default. Auto mode uses a classifier, a model that reviews actions instead of prompting you, and Claude Code sends its classifier requests to Claude Sonnet 5 by default. Some sessions differ, such as one running on Claude Sonnet 4.6 or one with an Anthropic-configured classifier model.

Server-side review also changes how often those requests happen. Run `/status` and look at `Auto mode server`. When it reads `Enabled`, the server reviews actions as part of the session's model requests, and Claude Code sends its own classifier requests only for calls that fall outside the server's review.